One-to-one DMs with Claude Tag in Slack are billed separately from channel work, and the payer depends on the sender. If the member has connected a Claude account, the DM bills to that member's own seat and not to the organization's usage balance. The seat's usual limits apply there, not the organization's spend limit. If the member hasn't connected a Claude account, the DM can bill to the organization's usage balance.